# Design note: a nightly job that runs Claude Code unattended

**Context.** A scheduled job calls Claude Code in non-interactive mode (`claude -p`) each night, with no person available to answer prompts.

```bash
claude --bare -p "Summarize this project" --output-format json > nightly.json
```

**Decision 1: start in bare mode.** The job passes `--bare`, which suits CI and other scripted environments. With it, Claude Code starts without loading hooks, auto memory, or `CLAUDE.md`.

**Decision 2: arrange credentials on the runner.** The runner has the Bash sandbox on, and later versions of the job may have Claude call `aws` or make an SSH-signed `git commit`. Such commands can fail in a `claude -p` run, because Claude Code v2.1.341 or later hides common credential locations from sandboxed commands by default. A retry outside the sandbox is no dependable fallback: if that retry needs approval and nobody is there to grant it, it is denied. Credential access therefore gets configured on the machine that runs the script.

**Decision 3: detect errors with `is_error`.** The job reads the `is_error` field before it uses `result`, so an error is never treated as Claude's answer. An API error that ends the run, such as a rate limit or a failed sign-in, sets `is_error` to `true` while `subtype` remains `"success"`. The job doesn't rely on `subtype` to spot that case.

**Decision 4: log estimated spend.** JSON output includes `total_cost_usd` and a per-model cost breakdown, so the job records spend without consulting the usage dashboard. The log labels both as client-side estimates that can differ from the bill. Should the job ever use `--continue` or `--resume`, the reported total will cover the entire conversation, earlier runs included.